**The SSH host has `parentSettingsBehavior` set to `"merge"`, so our Claude Desktop policy wins any conflict, right?**

It doesn't. `"merge"` keeps the host's Claude Code managed settings from replacing your Claude Desktop policy outright, but it doesn't give your values priority. Even under `"merge"`, values in the host's managed settings, in server-managed settings, or in a Claude apps gateway's `code` settings take priority over your policy's values.

Those settings can therefore loosen the sandbox. Examples are `sandbox.enabled` or `sandbox.failIfUnavailable` set to `false`. With such a value in place, Code sessions over SSH can still run although `sshHostSandboxUnavailable` is `refuse`. Check all three places for `sandbox` values that conflict with your policy.